**Q: I thought replaying was purely error recovery. Is there any other time an async-tool agent on a message thread needs it?**

There is a second case. A replay sends your own copy of the conversation in a new create request, and on message threads (Messages API, beta) with async tools it does two jobs.

One is the recovery you know: a continue request that sent a result came back with a 404 `thread_not_found`, so the replay includes that result.

The other is editing history. After a response that you leave out, the async tools procedure has you change the `user` message that you sent last. A thread is append-only, and no later request can alter a message already on it. Make the edit in your own copy, then replay in a new thread.